**Q: I turned on automatic prompt caching in the Claude API. I run a queue of separate tasks that all use the same system prompt. That's as good as it gets, right?**

No. Automatic caching only amortizes cost within one conversation, and your tasks are independent conversations. When many of them share a static prefix, place an explicit breakpoint, a `cache_control` marker, on that prefix. Explicit breakpoints are also the right choice when the layers of your prefix change at different rates.

The gain can be large: in the worked example in Anthropic's cookbook, a single explicit breakpoint on the static system prefix roughly halved cost per task across a queue of independent tasks. That number indicates direction and rough size, so measure your own queue to confirm it.